`credentials()` is a method on `ClientBuilder` in the Anthropic Rust SDK (beta). It takes an async function that fetches an access token, letting the application send its own tokens, for instance to a gateway behind a company's sign-in. The client caches the token, then refreshes it ahead of expiry or following a 401 response. Below, `oauth` is an `oauth2` crate client and `http` is the HTTP client for token requests.

```rust
let client = ClientBuilder::from_env()
    .base_url("https://gateway.example.com")
    .credentials(async move || {
        let request = oauth.exchange_client_credentials();
        let token = request.request_async(&http).await?;
        anyhow::Ok(AccessToken::new(token.access_token().secret()))
    })
    .build()?;
```